**Interview question with a model answer: retrying refusals on Claude Platform**

*Question.* "Our app calls the Claude API, and now and then a response comes back with `stop_reason` set to `refusal`. We want users to get an answer anyway. What are the options?"

*A strong answer.* The candidate names fallback: sending the same request to another model after the first one declines. They explain why it usually works, which is that each model has its own safeguards, and they volunteer the cost: the answer comes from the second model, which might be less capable.

Next they lay out three routes.

- **Server-side fallback** suits a team that wants the API to do the retry inside one request. The limit is that only permitted models can be named.
- **Client-side fallback** suits a team that uses the SDK and wants one setting on the client. Each retry is another request.
- **Your own retry** suits a team that needs custom logic and is willing to write it.

*Follow-up.* "Is all of this production-stable?"

A careful candidate separates two levels. Refusals and fallback are marked stable on seven platforms: Claude API, Amazon Bedrock, Amazon Bedrock (bedrock-runtime), Claude Platform on AWS, Claude Models on Google Cloud (Anthropic managed), Claude Models on Google Cloud (Google managed), and Microsoft Foundry. Server-side fallback and client-side fallback, however, are both in beta.

*Weak answers to watch for.* Promising that fallback always succeeds overstates it, since another model can usually answer but is not guaranteed to. Treating the two beta options as interchangeable also misses the difference: one keeps the retry within a single request, and the other sends a new request per retry.